All the other services of a warehouse inventory tool run in AWS's `us-east-1` region, and the Rust component that turns stock counts into plain-language summaries should send its Claude requests there too.

The Claude API Rust SDK (in beta) has a Bedrock Mantle client whose builder takes the region. First enable the Cargo feature for Amazon Bedrock:

```bash
cargo add anthropic --features bedrock
```

Then build the client:

```rust
let client = anthropic::platforms::bedrock_mantle::ClientBuilder::from_env()
    .region("us-east-1")
    .build()?;
```

`ClientBuilder::from_env()` finds the default AWS credentials, `.region()` names the AWS region, and `.build()?` produces the client or passes the error up.

Check the model before adopting this setup. The `bedrock_mantle` client is not the one for models served only on `bedrock-runtime`. Claude Opus 5.6 belongs to that group, so an inventory tool that uses it needs the `bedrock` module instead.